**Averaging the position of the first correct result**

Suppose a retriever handles two queries. For one, the first relevant chunk sits at position 1, and for the other it sits at position 2. Taking the reciprocals gives 1 and 0.5, and their average is 0.75. Any further correct chunks lower in either list leave the score unchanged, since just the earliest hit per query is considered. Written generally, the sum of 1/rank_i is divided by |Q|, the number of queries, with rank_i as the position of query i's first relevant item. The Claude Cookbook's retrieval augmented generation (RAG) guide names this calculation Mean Reciprocal Rank (MRR).